**How to update an older code-review prompt for Claude Opus 4.8**

A code-review harness is the prompt and surrounding pipeline that ask a model to find bugs. Recall is the share of real bugs that get reported, and precision is the share of reports that are real bugs. In internal evals, Claude Opus 4.8 beats prior models on both. A harness tuned for an earlier model can still show lower recall at first, and the likely cause is the harness, not weaker capability.

**Step 1: Search the prompt for restraining phrases.** Look for wording such as "be conservative," "don't nitpick," or "only report high-severity issues."

**Step 2: Understand what those phrases now do.** Claude Opus 4.8 might obey them more faithfully than earlier models did. It can examine the code to the same depth, spot the bugs, and then withhold the ones that it determines fall under your bar. Lower-severity bugs are the most affected. Precision typically goes up, and measured recall can go down.

**Step 3: Replace them with language that asks for coverage.**

```text
Report every issue you find, including ones you are uncertain about or consider low-severity. Do not filter for importance or confidence at this stage - a separate verification step will do that. Your goal here is coverage: it is better to surface a finding that later gets filtered out than to silently drop a real bug. For each finding, include your confidence level and an estimated severity so a downstream filter can rank them.
```

**Step 4: Measure the change.** Run the revised prompt on a subset of your evals or test cases, and check that recall or F1 score (a combined measure of precision and recall) improves. Adjust the wording and repeat as needed.